The claims ledger of the math-proof plugin's siege skill is a numbered list of claims, each marked PROVED, REFUTED or OPEN, kept alongside the running summary. Unlike the summary, it is never rewritten. The lines that the judge writes in a round are appended verbatim, and the numbering is added for the judge. An existing entry is removed from force only by appending an explicit RETRACT line that names its number.